Benchmark tasks that are publicly available can end up in a model's training, and a model may then reproduce parts of them. Anthropic tested how much this mattered for its Claude coding comparisons by setting aside the problems that a model judge flagged and counting again. Across caching, model, effort, upgrade and re-run results, rankings pointed the same way, ties stayed ties, score gaps moved under 2 points, and cost ratios moved 11% of their value at most. This SWE-bench Pro recall check has a limit: it cannot exclude exposure to problems the judge did not flag.